Teams that need electronic signatures quickly and simply, and that do not want to step out of their workflow to get them, are the stated audience for one e-signature plugin in the Claude marketplace. That plugin is DocuSeal, and the description of who it serves comes from its own marketplace listing, which says documents can be sent for signing through Claude.